# Prompts in the Model Context Protocol

The Model Context Protocol (MCP) gives servers a standard way to offer prompt templates to clients. A prompt supplies structured messages and instructions for working with a language model. A client can do three things with a server's prompts: find out which ones exist, fetch the contents of one, and pass arguments that customize it.

## Who controls a prompt

MCP describes prompts as user-controlled. Servers publish them with the intent that a person can explicitly pick one to use. The term concerns who decides when a prompt is used, and it does not mean that the user authors the text. The server defines what the prompt says.

A person usually reaches a prompt through a command they start in the user interface, with slash commands as the familiar case. The protocol requires no particular interaction model, so an implementor may choose whatever interface pattern fits the product.

## How a prompt is described

A client learns about prompts from the `prompts` array in the result of a `prompts/list` request. This is the example entry from MCP specification version 2026-07-28:

```json
{
  "name": "code_review",
  "title": "Request Code Review",
  "description": "Asks the LLM to analyze code quality and suggest improvements",
  "arguments": [
    {
      "name": "code",
      "description": "The code to review",
      "required": true
    }
  ],
  "icons": [
    {
      "src": "https://example.com/review-icon.svg",
      "mimeType": "image/svg+xml",
      "sizes": ["any"]
    }
  ]
}
```

The entry has five fields: `name`, `title`, `description`, `arguments` and `icons`. Each argument is described by its own `name`, `description` and `required` flag, and here the single argument `code` is required. Each icon has `src`, `mimeType` and `sizes`.